An in-progress cloud account link doesn't follow you from a laptop's browser to one on another machine, because Anthropic's Verification Portal keeps the attempt in a single browser. Saving also doesn't start when you enter the account ID. It starts when the verification setup in your cloud is done and you confirm that by clicking **I've granted access**.